**Is there an example anywhere of getting Zoom virtual agent events from a web page into my iOS code?**

Yes. The partner-built Zoom plugin in Anthropic's knowledge-work-plugins GitHub repository has a virtual-agent skill, and that skill includes an iOS example file called `js-bridge-patterns.md`. The file holds JavaScript snippets written as Swift multi-line strings, ready for injection into the web content. Each snippet takes an event from the Zoom Campaign SDK web content and passes it to native iOS code by calling `postMessage` on a named handler under `window.webkit.messageHandlers`. The full path is `partner-built/zoom-plugin/skills/virtual-agent/ios/examples/js-bridge-patterns.md`, and it covers exit and common handlers, support handoff, and a URL handling policy.